**The MRPeasy plugin in the Claude marketplace**

MRPeasy is a plugin listed in the Claude plugin marketplace at claude.com/marketplace/plugins/mrpeasy, where an "Add to Claude" link accompanies its description. The plugin shares its name with MRPeasy, a manufacturing ERP (enterprise resource planning) system, and its purpose is to open a user's account in that system to Claude for reading. The data travels through MRPeasy's own MCP (Model Context Protocol) server.

According to the marketplace listing, the access is read-only. The plugin retrieves what is stored in the account and does not write to it.

The listing names the kinds of records that fall within this access:

- customer orders
- inventory and low stock
- purchase orders
- manufacturing orders
- BOMs (bills of materials) and routings
- shipments
- invoices
- reports

Three separate order types appear in that list: customer, purchase and manufacturing. Stock information, BOMs and routings, shipments, invoices and reports make up the remainder.

Under the heading "What's included", the listing shows two components with similar names. The first, written Mrpeasy, connects to app.mrpeasy.com. The second is named mrpeasy-data. The spelling therefore distinguishes three things: MRPeasy is the plugin and the ERP system, Mrpeasy is the component that makes the connection, and mrpeasy-data is the other component delivered with it.